In review, declined, or still approved: these are the three possibilities that a platform on the Claude API asks its customer about first when zero data retention (ZDR) approval doesn't appear. The customer in this case is an end customer who applied to Anthropic directly, and Anthropic's review can take several weeks. Asking is necessary because a user profile whose `data_retention_exemption` status isn't `active` doesn't state the cause.